# Worked Example: Dividing a Financial Question Between Claude and Infrastructure

Suppose an analyst using Kepler Finance, Kepler's Claude-based research platform, asks for a company's inventory days outstanding over the last eight quarters. Two best practices that the Kepler team shared in Anthropic's April 30, 2026 article show how such a request should be divided.

**First, assign the jobs.** Under the practice "Give Claude the right job," each kind of work has an owner:

| Work | Owner |
|---|---|
| Working out what the answer needs: the right formula, the correct fiscal periods, any restatements | Claude (interpret, decompose, reason) |
| Pulling the figures | A query engine |
| Computing the result | A formula engine |

**Second, choose a model for each Claude stage.** The practice "Match models to stages" assigns complex reasoning to Claude Opus and constrained, high-throughput tasks to Claude Sonnet. In Kepler's pipeline at that date, Opus 4.7 handled work such as decomposing intent and producing structured execution plans, while Sonnet 4.6 covered the higher-throughput stages. The Kepler team holds that a single model for everything gives up either quality or cost.

**The same split in other fields.** Anthropic's article says Kepler's architecture applies wherever professionals need verifiable answers from large document collections. A healthcare provider might reconcile clinical trial data against treatment protocols, and a legal team might trace precedent across decades of case law. The article describes one pattern across these cases: "Claude reasons about the question and infrastructure guarantees the answer."